`userPluginUploadsEnabled` is a boolean managed-configuration key in Claude Desktop on 3P, shown in the app as "Allow user-added plugins" and available since version 1.37937.0. It decides whether users can add their own plugins. With the key off, the app hides every option for adding a plugin and refuses uploads. Plugins that are already installed stay in place, and plugins put on disk outside the app are neither removed nor blocked. The key applies only while the app runs in third-party mode.